Jonas is about to add a folder named `objects` to a CAD export project. A colleague lost track of a folder with that name last week while Claude was running commands, and Jonas is considering an awkward substitute name just to avoid trouble.

He can use the name he wants. The behavior comes from Bash sandboxing in Claude Code, where Claude's shell commands run in a restricted sandbox. After a sandboxed command ends, Claude Code can rename or delete new `HEAD`, `objects`, or `refs` entries, which can make a folder resemble a bare git repository. Two precautions together keep a new `objects` or `refs` folder in place. First, Jonas starts his Claude Code sessions with no `HEAD` file or `HEAD` symlink beside the folder. Second, he leaves something inside the folder so that it isn't empty.